`cache_read_input_tokens` reports how much of a Claude API request's input was served from the prompt cache, the stored copy of a prompt prefix that earlier requests wrote. On most models, those tokens are not counted toward input-token rate limits; Haiku 3.5 is the documented exception. An entry that survives an idle gap lets the next request read its prefix from cache, so on models other than Haiku 3.5 that prefix consumes no rate-limit allowance. Keeping entries alive across gaps can therefore raise effective throughput as well as cut cost.